`.mcp.json` in `litigation-legal`, the Litigation Counsel Plugin of Anthropic's claude-for-legal repository, ships with two general connectors. Slack lets the plugin search messages, read channels and find discussions. Google Drive lets it search, read and fetch documents. The plugin is designed to be useful with nothing connected. For pulling from Relativity, DISCO, CLMs or email, integration skills can be added without changing the core architecture.